`anthropic.ErrSessionTerminated` is the one error that the Go loop around the Claude Managed Agents session tool runner does not treat as fatal. That loop ranges over `runner.All()`, which drives the runner as it executes allowed custom tool calls. Each non-nil error is tested with `errors.Is`, and anything other than `ErrSessionTerminated` is handled as a real failure.

```go
for _, err := range runner.All() {
    if err != nil && !errors.Is(err, anthropic.ErrSessionTerminated) {
        panic(err)
    }
}
```